An instructional technologist is reading the data file behind a civics lesson and wants to know where the subject, standard and guiding question are stored. In Anthropic's `k12-lesson-plan-creation` skill, that file is `lesson.json`, and at Step 5 (Output) Claude is told to register social studies content in its `shared` object, from which documents pull material with `from_shared`. The keys she is looking for are these:

- `shared.subject` is `"Social Studies"`.
- `shared.standard_code` and `shared.standard_text` hold the standard, verbatim.
- `shared.supporting_question` holds the narrower question the single lesson investigates, as one student-facing sentence.
- `shared.vocabulary`, `shared.misconceptions` and `shared.look_fors` follow the schema in `references/lesson-json.md`.

The mapping sits in the skill's social studies reference file, `references/social_studies.md`, in the repository anthropics/k12-teacher-skills.